**Q: I'm new to Managed Agents and keep seeing "agent" and "deployment" used separately. Aren't they the same thing?**

They're related but distinct. In Managed Agents, a beta part of the Claude API, a deployment is a configured instance of an agent. It ties the agent to the pieces required for autonomous running: an environment, credentials, initial events and, optionally, a schedule. A deployment doesn't have to have a schedule.

Picture a deployment named "Daily order report". It points at one agent, names an environment, carries the opening message "Compile yesterday's orders into report.md." and has a cron schedule for weekday mornings. The API represents it as a `BetaManagedAgentsDeployment` object, which is what the Unpause Deployment endpoint returns.